**Verify on your own eval before trading model tier for effort**

A cost result that held on one benchmark may fail on another, so a Claude app's own eval decides whether moving up a model tier and down in effort saves money. The evidence for that move comes from tasks of ordinary size billed at list prices, and it varies by benchmark. Those conditions bound the pattern called "stronger model at lower effort", which a search verifies and does not assume.